An item's `endpoint_url` in the `anthropic_telemetry_destinations` data source of the Anthropic Terraform provider is the base URL of the destination's OTLP/HTTP endpoint, returned exactly as it was registered. When the API delivers, it appends the per-signal path, such as `/v1/traces`, to this base. The exception is a destination that has `traces.endpoint_url` set, in which case that path is not appended.